Anthropic's Claude Cowork product guide gives new users a simple way to begin. It recommends starting with one real task that week, handing it to Claude Cowork and seeing what comes back. The guide adds that the habits it describes compound from that first handoff, so the single task is the starting point for the rest of its practices.